**CoDesign: an overview of the plugin**

CoDesign, which appears under the spelling "Codesign" in the Claude marketplace on claude.com, is a plugin for design work done by AI agents. Its listing says that it gives agents such as Claude Code, Codex and PI a real design engine, so that what they produce is a genuine, editable design and not a flat image. The listing's other claims describe how material enters that engine, how it is corrected, how it leaves, and where the work happens.

On the way in, the plugin accepts existing work. The listing names four kinds of file that can be brought in: InDesign, Photoshop, PowerPoint and PDF. It states that these files stay editable.

For corrections, the listing says that every design opens in a built-in editor for manual fixes. A person can therefore adjust a design by hand after an agent has worked on it.

On the way out, CoDesign's listing names two kinds of export. One is the print PDF, with CMYK (the four-ink color model used in printing) and bleed (artwork that extends past the trim edge). The other is video.

As for where it operates, the listing states that CoDesign runs on the user's own machine and needs no account. The Codesign component included with the plugin carries the label "Runs on your computer".